An invoice for one paused-and-continued Claude turn can cover more requests than the application's logic seems to need. Suppose the code opened the turn, resumed once, and sent that resumption a second time as a retry, with the API serving all three. All three are charged. This follows from how Resumable Messages (beta) is priced: the API bills each request of the turn that it serves, and retried requests get no exemption.